**Q: I've been assuming that the Zoom Video SDK for Linux gives me raw audio as PCM and raw video as I420. Have I got that right before I plan my processing code?**

You have. According to the Linux API reference that ships with the Zoom plugin for Claude, `AudioRawData` is the audio raw data handler and works with PCM. `YUVRawDataI420` is the handler for raw video, which is YUV data in the I420 format.

Two related classes sit beside them among the raw data interfaces of the Zoom Video SDK for Linux. `YUVProcessDataI420` represents YUV processing data, and `IYUVRawDataI420Converter` is the I420 YUV converter.